Calendar and Reminders in Claude Duet for Mac let Claude read, add, change, and delete events and reminders on the Mac once the user allows it. They are available on Pro, Max, and Ultra plans in the United States. Settings > This Mac controls whether Claude asks first. With the Always option, Claude still asks before deleting, changing more than five items at once, changing an event with invitees, or changing a whole repeating series. It can also ask when the chat isn't on screen, such as for a message sent from the phone.